# Reply to a developer: Claude Opus 4.7 and background compaction on Microsoft Foundry

You asked whether your document-drafting assistant on Claude Opus 4.7 can use background compaction on Microsoft Foundry. The answer depends on how your Foundry models are hosted.

Background compaction, also called async compaction, lets the Messages API write a summary of the conversation while your users keep talking, and you swap the summary in when it arrives. It is in beta wherever it is offered, and each platform supports its own selection of models. The longest list has 18 models (the Claude API) and the shortest has 7.

That shortest list belongs to Microsoft Foundry (hosted on Azure): Claude Opus 5.5, Opus 5, Opus 4.8, Sonnet 5.6, Sonnet 5.5, Sonnet 5 and Haiku 5.5. Opus 4.7 is not on it. Azure hosting is in fact the only supported platform where Opus 4.7 is missing for this feature, and the same is true of Claude Fable 5.1 and Claude Fable 5.

Microsoft Foundry (hosted on Anthropic) has a separate list of 17 models, identical to the one for Claude Models on Google Cloud (Google managed), and Opus 4.7 is among them.

You therefore have two routes:

1. Keep Claude Opus 4.7 and use Foundry hosted on Anthropic.
2. Stay with Azure hosting and move to a listed model, such as Claude Opus 4.8, Opus 5 or Opus 5.5.

On either route your requests need the beta header `compact-2026-09-04`. Beta headers are how Claude Platform gives access to experimental features and new model capabilities that have not yet joined the standard API.